Six choices are offered, as multiple choice, when Anthropic's Small Business plugin asks an owner how documents like proposals should be delivered: a styled page (HTML artifact), Word documents, plain markdown or text files, Notion pages, Canva Docs, or "Whichever fits the moment." In that same order, the answers are saved as `visual artifacts`, `docx`, `md`, `notion`, `canva` and `best for skill`. The saved value is written to the plugin's `Output preference` line.